**Claude Code keeps pausing to ask me about small stuff I don't care about. I'd rather it just made a sensible guess and got going. Any setting for that?**

Try the Proactive output style, one of the built-in instruction sets that change how Claude works for a whole Claude Code session. Under Proactive, Claude begins implementing the moment you send a task and settles routine decisions with reasonable assumptions instead of stopping to ask. It also stays out of plan mode unless you request a plan. The style suits you if you're willing to correct course when an assumption turns out wrong, and you can redirect Claude at any point.